**One teammate swears she tags everything, yet she still has untagged cost. I also see a value beginning `anthropic:unknown`. Did someone create that?**

She may well be right. In Usage and Cost Analytics API reports with chat and session tags (labels on chats and on Claude Code and Cowork sessions outside claude.ai projects), some cost carries no tag value even when a member tags all of their work. Cost without a value doesn't prove that someone skipped tagging.

As for the odd value, anything starting with `anthropic:unknown` is not among your tag's values, so don't treat it as a real cost code when charging costs back. These reports are in beta for eligible Claude Enterprise organizations.